# Glossary: terms met when using the Anthropic PHP SDK

**Buffering client.** An HTTP client that holds the response body until it is complete. With one in use, a stream from the Claude API hands over all of its events at once at the end. Installing Guzzle resolves this, as does supplying a streaming-capable PSR-18 client (PSR-18 is the PHP HTTP client standard) through the `streamingTransporter` request option.

**Builder.** The alternative way to create a value object: instantiate the class, then call a setter-style method, as in `(new Base64ImageSource())->withData('U3RhaW5sZXNzIHJvY2tz')`.

**Named parameter.** An argument written with its name, such as `maxTokens: 1024`. Methods like `$client->messages->create(...)` are called with `maxTokens:`, `messages:` and `model:`. Naming is mandatory for every parameter that has a default value.

**Server-Sent Events (SSE).** The mechanism that the SDK uses for streaming responses. The method is `createStream`, the result is iterated with `foreach`, and `$event->type` tells what kind of event arrived:

```php
$stream = $client->messages->createStream(
    maxTokens: 1024,
    messages: [['role' => 'user', 'content' => 'Describe a tide pool.']],
    model: Model::CLAUDE_OPUS_5_6,
);

foreach ($stream as $event) {
    echo $event->type . PHP_EOL;
}
```

**`Model` constant.** An identifier for a model from `Anthropic\Messages\Model`, for example `Model::CLAUDE_OPUS_5_6`.

**Value object.** A data-holding SDK class such as `Base64ImageSource`.

**`with` constructor.** The static method recommended for initializing value objects, called with named parameters: `Base64ImageSource::with(data: 'U3RhaW5sZXNzIHJvY2tz', ...)`, where the ellipsis stands for further arguments.